A high school teacher finished importing his claude.ai history into Claude Desktop on third-party (3P), which runs on his school's inference provider, and closed the wizard when the bell rang. Now he has two lesson-planning projects with matching names and thinks he missed his chance to combine them.

The choice is still available outside the wizard. On the **Projects** page, **Merge into existing** and **Keep separate** appear in a row under the duplicate project's card, and also at the top of the duplicate project's own page. They are there for anyone who closed the wizard before choosing, or who was never shown its **Duplicates** step.

To combine the two, he clicks **Merge into existing**, which moves the imported chats and sessions into his existing project and removes the duplicate.